**Placement rules for turn-scoped system messages**

A turn-scoped system message (`clear_at: "next_user_message"`, in beta on the Claude Messages API) obeys the same placement rules as any system message that carries content. This holds whether it still renders or has been cleared by a later user message. A `user` message placed directly after it returns a 400 error, so an `assistant` turn has to separate the two. In a tool loop, collect every tool result from a round into a single user message, then append the reminders after that message.